Sales reps using an account-research tool want to know who reports to whom at a prospect company. The answer sits in an org chart inside a PDF, drawn as boxes and lines. The developer's text scraper returns a heap of names with the hierarchy gone.

Sending the PDF itself to the Claude API keeps the picture. With PDF support, each page is converted into an image, and Claude receives that image together with the text extracted from the page. This is why a developer can ask for insights on charts, diagrams and other non-textual content.

The request to an active model such as `claude-opus-5-6` carries the file in a `document` content block, followed by a text block like "Who reports to the head of operations in this chart?" Because the feature relies on Claude's vision capabilities, the limitations of other vision tasks apply here too.